Kwame's review page shows an empty panel for certain flagged Claude API messages. The call succeeded, yet the conversation isn't there, and reviewers keep asking him what happened to it.

His page reads from Get Review Item, the beta Compliance API endpoint `GET /v1/compliance/review/items/{item_id}`. When `details.content` is null, `details.content_unavailable_reason` explains why. Type `not_captured` means that no copy of the message was stored. Type `stored_copy_unavailable` means that a copy was stored and can't be returned. The reason is null whenever `content` is set.

```json
"content": null,
"content_unavailable_reason": {"type": "not_captured"}
```

Kwame can display a distinct notice for each reason, with a fallback for new types that can appear. The message details also include `message_id` and `model`, the model that the call named, which is null when none was recorded.